Marta runs quality checks at a small robotics shop and wants software to analyze what appears on camera during Zoom video sessions. Her code runs on a Linux machine, and the analysis needs the individual frames as input.

The Zoom plugin covers this case. It is a Claude plugin for planning, building and debugging Zoom integrations, kept in the partner-built folder of Anthropic's `knowledge-work-plugins` GitHub repository. Its Video SDK skill for Linux includes an example titled "Raw Video Capture (Linux)", at `partner-built/zoom-plugin/skills/video-sdk/linux/examples/raw-video-capture.md`.

The example says to use raw video capture when frames are needed for recording/transcoding, computer vision, or streaming to a third party. Marta's work is computer vision, so the pattern fits. The example presents the pattern as "a minimal starting point for frame capture and downstream processing", so she can begin there and add her analysis as the downstream step.